**Q: Our team has a house slide template and a standard budget workbook. If I put them in a skill, will Claude just approximate the look, or can it use the real thing?**

It can use the real thing. When you build a skill with a specific Excel or PowerPoint template, the Claude for Excel and Claude for PowerPoint add-ins for Microsoft 365 can load that template exactly into the file you currently have open.

The add-ins draw on the skills you've enabled in your Claude settings, so make sure the template skill is toggled on. Then either describe the task naturally or type `/` in the add-in sidebar and select the skill.